Four parts of a Claude API request can be named as the place where it first departed from the previous request: the model, the system prompt, the tools and the message history. Cache diagnostics labels them `model_changed`, `system_changed`, `tools_changed` and `messages_changed`. Two further labels, `previous_message_not_found` and `unavailable`, cover turns for which no comparison came out at all. These six labels are the complete set of `type` values of the discriminated union called `cache_miss_reason`, found in the response's `diagnostics` field.